**MCP tools for actions**

An MCP tool is the right choice for any action an MCP server should let Claude perform. The other two things a server can offer are unable to change anything: a resource is read-only data, and a prompt is just a saved message. On a server that lets staff reserve meeting rooms by asking Claude, making the reservation is an action, so the developers implement it as a tool named `book_room`, which Claude calls when a task needs it.